An organization that can't mark its customers as eligible for zero data retention (ZDR) should verify two things: that it accepted the Platform Zero Data Retention terms, and that its credential comes from the organization serving those customers. The Claude API signals this case with `403` on the beta user profile update, the same status it returns for a credential below the developer role. Lacking access to the eligibility list produces `400`. A failed access check on Anthropic's side produces `503`, which you retry.